To see which of her platform's users are under some kind of enforcement, a support engineer at an online course provider fetches every user record through Java and sorts them in her own loop.

Beta user profiles in the Anthropic Java SDK offer a direct route. Version 3.18.0, released on 2026-12-07, added a filter on enforcement status when listing profiles, together with the fields `enforcement_status` and `enforcement_actions`. She can apply the filter in the list call and read those two fields on the results.

The same release added `programs` and `policy_attestations` to beta user profiles, as well as eligibility list methods (list, retrieve and download) with typed errors. Reading or writing `policy_attestations` requires the beta value `platform-efs-attestation-2026-11-05`, which the eligibility list methods send themselves.